To tell Claude which of Anthropic's Skills to use for a document, the Python code in the Claude Cookbook's financial applications notebook (published October 15, 2025) passes a list holding a small object. That object states who provides the Skill, which Skill it is and which version to use, under the keys `type`, `skill_id` and `version`. A request for an Excel workbook, for example, carries this list:

```python
skills = [{"type": "anthropic", "skill_id": "xlsx", "version": "latest"}]
```